`output_config.effort` at the top level of a request can be changed, added or removed on a retry that redeems a fallback credit token (beta), even though `output_config` otherwise has to match the refused request. This freedom exists on the Claude API, Claude Platform on AWS and Microsoft Foundry. It disappears when the token came from a message thread, or when the retry must also leave out `thinking` or `output_config.task_budget`.